Marcus, a backend engineer at an insurance broker, needs scripts that add, edit and remove the help articles behind the company's Zoom bot. A colleague is building a screen for support agents that runs inside the Zoom client. Both started in the same Claude skill, and both jobs reach beyond it.

The `build-zoom-virtual-agent` skill, the Zoom Virtual Agent reference in the partner-built Zoom plugin (`anthropics/knowledge-work-plugins`), has a routing guardrail: rules for when Claude should chain, meaning combine, it with other skills in the plugin.

When a user needs backend knowledge-base CRUD (create, read, update, delete) or automation scripts, the guardrail tells Claude to chain with the rest-api and oauth skills, at `../rest-api/SKILL.md` and `../oauth/SKILL.md`. That is Marcus's case. When a user is implementing Contact Center app surfaces inside the Zoom client, as his colleague is, it tells Claude to chain with `../contact-center/SKILL.md`.